**`inference_geo` (Claude Managed Agents)**

`inference_geo` is the Claude Managed Agents setting for inference geography pinning. Pinning determines the region in which model requests run, and it is used for residency. It applies when compliance requires those requests to run in a specific region. Geography pinning is one of five production pieces for a Managed Agents app, next to MCP (Model Context Protocol) toolsets, vaults, webhooks and the resource lifecycle verbs.